A load test for a screenwriting assistant includes hundreds of edgy prompts that Claude Fable 5.2 declines before writing a single word. The developer subtracts them from both the cost forecast and the throughput plan, reasoning that an empty reply consumes nothing.

Neither subtraction is safe. For a refusal that comes before any output, the refusal category determines whether it is billed, so some may be charged. Rate limits make no such distinction: the refused request counts against them whether billed or not. The throughput plan should include every refused call, and the cost forecast should treat refusals by category. If the assistant retries declined requests on a different model, fallback credit also matters. It refunds the prompt-cache cost that comes from switching models.